Nobody on a language-learning app's team remembers who wrote the expected answers in the test suite for their Claude API grammar coach. Some may have come from a teacher, others from a script that called a model.

An eval audit asks where the ground truth (the expected answers) came from and records the answer as a tag. The tag has three possible origins:

- human-written
- human-verified
- a model's outputs, together with which model produced them

The third origin needs the model's identity because of its effect on scoring. When expected outputs are a model's outputs, matching against them rewards imitating that model rather than being right. With the tag recorded, the team can tell whether a planned comparison involves the model that wrote the gold. Model A's outputs must never serve as gold when the question is model A versus model B.